**I'm reviewing a data-analyst skill a teammate generated. What does Anthropic's data-context-extractor example say such a skill shows off?**

The file `references/example-output.md` of the `data-context-extractor` skill, in the `data` plugin of Anthropic's anthropics/knowledge-work-plugins repository, closes by listing eight elements that its sample skill for the fictional company ShopCo demonstrates:

1. Complete frontmatter with a triggering description
2. Dialect-specific SQL notes
3. Clear entity disambiguation
4. A terminology glossary
5. Standard filters as copy-paste SQL
6. Metric definitions with formulas
7. Navigation to reference files
8. Real, runnable query examples

In that sample the dialect is Snowflake, entity disambiguation means separating the different things "customer" can refer to, and the runnable queries include daily GMV (Gross Merchandise Value) by channel and customer cohort retention.